`FirstOrDefault() is { } textBlock` is the guard in the Claude C# SDK's raw-schema example for structured outputs, the feature that makes Claude's response follow a JSON schema. The condition unwraps each content block through `block.Value`, filters to `TextBlock` and tests whether one was found. Deserialization of `textBlock.Text` into a `JsonElement` happens only inside the `if`.

```csharp
if (response.Content.Select(block => block.Value).OfType<TextBlock>().FirstOrDefault() is { } textBlock)
{
    var contact = JsonSerializer.Deserialize<JsonElement>(textBlock.Text);
    Console.WriteLine(contact);
}
```